**Messages 1–30 got summarized, and 31 is a useless "ok thanks". May I start the retained part at 33 and keep Claude's thinking?**

No, that gap breaks it. For thinking in kept turns to stay valid after a Claude API compaction block, the kept turns must directly follow the summarized messages. Here the block has to be followed by message 31, then 32, then 33. Skipping a message at that boundary violates the condition, and so does inserting one. Two related rules apply: send every kept message exactly as it is in your history, and don't send any of messages 1–30 again. These conditions hold for models with preserved thinking, such as `claude-haiku-5-5`, which check earlier thinking against the conversation that produced it. Compaction with preserved thinking is in beta under `compact-2026-09-04`.